**New to Claude Tag here. One of our Slack threads has a tricky problem. Is there some way to tell Claude to work harder on just that thread?**

There is. Claude Tag in Slack gained an effort command in the week of December 14–18, 2026. Mention Claude in the thread and include `!effort` followed by a level. Anthropic's example uses the level `xhigh`:

```
!effort xhigh
```

The level sets how hard Claude works, and it applies to the thread where you mention Claude with the command.